**Q: I'm new to Anthropic's tooling, and a teammate told me the SDKs aren't MIT-licensed anymore in the latest big releases. Is that true?**

Your teammate is right. With the new major versions released alongside API version 2026-10-21, the license of Anthropic's client SDKs and of the ant CLI, its command-line tool, moved from MIT to Apache 2.0. Anthropic's changelog ties the move to the releases themselves, so it applies whichever API version you send. The releases concerned are Python SDK 2.0.0, TypeScript SDK 1.0.0, C# SDK 13.0.0, Go SDK 2.0.0, Java SDK 3.0.0, PHP SDK 1.0.0, Ruby SDK 2.0.0 and ant CLI 2.0.0. Sending an API version other than 2026-10-21 from one of these releases does not keep it under MIT.